Half-finished experiments on feature branches keep triggering Claude API calls in a sheet-music transcription tool's GitHub Actions pipeline. The maintainer added an `if` condition to the workflow file as a stopgap, but wants access itself limited to the protected branch.

The limit belongs in the federation rule of Workload Identity Federation (WIF). The rule determines which workflow runs can exchange GitHub's identity token for a short-lived Anthropic access token, and the token carries a `ref` claim. Adding `ref` under the `claims` of the rule's `match` block pins it to one branch:

```json
"match": {
  "subject_prefix": "repo:your-org/your-repo:*",
  "audience": "https://api.anthropic.com",
  "claims": {
    "ref": "refs/heads/main"
  }
}
```

With `"ref": "refs/heads/main"` in place, pull-request runs and feature branches do not match. A project that ships from a release branch puts that branch's ref there instead of `main`.